Before using risk detection to review agent sessions in self-hosted Claude Managed Agents, look at which service supplies inference. The Claude API and Amazon Bedrock are supported. Microsoft Foundry is supported as well, with a model ID mapping required whenever the deployment name isn't the same as the model ID. Claude Models on Google Cloud (Google managed) is the fourth option, and it needs `publishers/anthropic/models/claude-haiku-5-5:structured_outputs` to be allowed in an organization policy. The policy to edit is `constraints/vertexai.allowedPartnerModelFeatures`.